Players of a text adventure game talk to a narrator over many turns. When the first-choice model declines a turn, Femi's server gets the reply from a backup model, but the next turn starts over at the first model because nothing recorded the switch.

Claude Platform's pattern for retrying refusals in application code keeps the conversation on whichever model answered. A refusal is a response with `stop_reason: "refusal"`. After the retry loop finishes, `response.model` names the model behind the final response, and the app saves it with the conversation for later turns. In the Python SDK, with `messages` holding the turns so far and `session` being Femi's own record:

```python
session["model"] = response.model

# A later turn
response = client.messages.create(
    model=session["model"],
    max_tokens=1024,
    messages=messages,
)
```

If `claude-haiku-5-5` declined and `claude-sonnet-5-5` replied, the rest of that player's story is sent to `claude-sonnet-5-5`.